**How do I get a file out of a Claude Managed Agents session and onto my own disk from a PHP script?**

You need the file's ID, so list the session's files first, then download by ID and write the result out. In the Claude PHP SDK both calls are on `$client->beta->files`:

```php
$files = $client->beta->files->list(
    scopeID: 'sesn_abc123',
    betas: ['managed-agents-2026-04-01'],
);
$content = $client->beta->files->download($files->data[0]->id);
file_put_contents('output.txt', $content);
```

In the listing, `scopeID` is the session ID and `betas` names the Managed Agents beta. The `download` method takes a file ID as its argument; this example picks the first entry in `data`. Its return value can be handed straight to PHP's `file_put_contents`, which saves it here as `output.txt`.